ISO/IEC 25010 is the standard cited when Anthropic's role prompting example shows Claude how to answer a question on best practices; the sample reply begins "Per ISO/IEC 25010, we prioritize...". The aim is for an enterprise assistant's answers to point to a standard, whether the company's own or an industry practice. The prompt for the AcmeBot persona states that aim as a standing rule: "Always reference AcmeTechCo standards or industry best practices".